**Skills as a store of project knowledge: the Skyline library**

In Claude Code, a skill is an open format for giving an agent capabilities and expertise. Brendan MacLean, principal developer of the Skyline protein analysis software at the University of Washington's MacCoss Lab, tells developers on legacy codebases to invest in a library of skills. The purpose, in his advice, is to encode domain knowledge that any Claude instance can load.

Skyline is a demanding case for this idea. The open source project has been in active development since 2008, and the lab's codebase holds 700,000+ lines of C#. MacLean keeps the project's AI context in a separate repository, pwiz-ai, where a root `CLAUDE.md` file handles environment setup and points Claude to documentation. The expertise itself sits in skills.

One design rule governs those skills, and MacLean's phrase for it is "reference do not embed." A skill does not carry its own copy of the material. It points into a central documentation knowledgebase, which keeps each skill lightweight and easy to maintain.

The skills that MacLean uses most include these three:

- The **skyline-development** skill orients Claude to the Skyline project and to its documentation.
- The **version-control** skill encodes the commit and PR (pull request) conventions that are specific to the project.
- The **debugging** skill covers the investigation of bugs and failures.

Anthropic describes this library in its article "Onboarding Claude Code like a new developer: Lessons from 17 years of development," which bases MacLean's advice on 17 years of onboarding developers and more than a year of applying the same method to Claude Code.